A personal budgeting app lets users drop in their monthly bank statements so that Claude can list the transactions. Some banks deliver statements that ask for a password on opening, and the developer is deciding how the upload screen should treat them.

PDF support on the Claude API works with any standard PDF, with one format requirement: the file must carry no password and no encryption. A locked statement falls outside what Claude accepts in a `document` content block, the part of a Messages API message that holds a PDF.

The app should check each upload for protection before building the request, and ask the user for an unlocked, unencrypted copy when it finds any. An ordinary statement can go to Claude as it is, provided the request stays within the size and page limits.